**Presentation and validation, with no blocking**

One field in a Claude API tool definition shapes how a model such as `claude-sonnet-5-6` sees the tool, and the same field gets validated against the request's `tool_choice`. Those are its two effects. Stopping a direct call at the API level is not among them: the model receives strong guidance to follow the listed callers, while the client remains responsible for handling a direct `tool_use`. This field, used in programmatic tool calling to mark tools as callable from code execution, is `allowed_callers`, with values such as `["direct"]` and `["code_execution_20260120"]`.